**Do tool calls and tool results need their own cache markers in Claude?**

They can be cached without markers of their own. Earlier `tool_use` turns from the assistant and `tool_result` turns from the user are part of the conversation, which is cached incrementally by a single marker on the final user message's text block. Tool definitions work similarly: marking only the last item in `tools` covers every definition. Both markers are the prompt caching field `"cache_control": {"type": "ephemeral"}` in the Claude Messages API. This JSON shows the tool placement.

```json
{
  "tools": [
    {
      "name": "search_documents",
      "description": "Search through the knowledge base",
      "input_schema": {
        "type": "object",
        "properties": { "query": { "type": "string" } },
        "required": ["query"]
      }
    },
    {
      "name": "get_document",
      "description": "Retrieve a specific document by ID",
      "input_schema": {
        "type": "object",
        "properties": { "doc_id": { "type": "string" } },
        "required": ["doc_id"]
      },
      "cache_control": { "type": "ephemeral" }
    }
  ]
}
```